**Eight-Category Launch Review Framework**

The Eight-Category Launch Review Framework is a reference document that ships with the launch-review skill of the Product Counsel plugin (product-legal), in Anthropic's GitHub repository anthropics/claude-for-legal. Its path is `product-legal/skills/launch-review/references/seven-category-framework.md`; the filename says seven, while the document's title and contents cover eight categories. It was adapted from internal product-legal practice and serves as the default when a team has no framework of its own. Every category comes with a key question and an auto-skip condition, meaning the circumstance in which that category can be passed over.